To put Anthropic's Claude app on an iOS device, a person goes to the App Store and types "Claude by Anthropic" into the search field. The download begins once they tap "Get" on the app listing that the search returns. The app installed by these steps is Claude for iOS.